"The terms list it, so we're covered," says a product manager at a textile-sourcing marketplace, reading model names from the agreement with Anthropic. The engineer about to stop Amazon Bedrock from storing requests wants to verify each one.

The engineer is right to check. With zero data retention (ZDR) for end customers on Bedrock, AWS's program might not include every model that the Anthropic terms cover. Before setting the account's retention mode to `none`, send the request under "Check a model's effective mode and allowed modes" in [AWS's data retention guide](https://docs.aws.amazon.com/bedrock/latest/userguide/data-retention.html) for each model in use. Only the `bedrock-mantle` endpoint has this request.

If `allowed_modes` includes `none`, the account can use that model with ZDR. If it doesn't, leave the mode and contact the Anthropic account team. Claude Fable is the exception: for an account or project serving it, don't change the mode, and contact the account team.